**Q: What happens if we rush an agentic coding rollout?**

Anthropic's article "How to scale agentic coding across your engineering organization" names three consequences for teams that rush deployment without proper planning: they encounter resistance, they get inconsistent results, and they have difficulty demonstrating value. Teams that deploy agentic coding thoughtfully have a different experience, according to the same article, with meaningful improvements in development velocity and in engineer satisfaction. Agentic coding refers to tools such as Claude Code that handle multi-step tasks with broader context than code completion has. Anthropic attributes the difference between the two outcomes often to execution.